**Finding which MCP server is behind a permission request (TypeScript Agent SDK)**

When a tool named `mcp__*` needs permission, an application can learn both the serving MCP server and the origin of that server's definition. From Agent SDK v0.3.274 on, the TypeScript Agent SDK supplies them to the `canUseTool` callback as two strings, `name` and `source`. They sit in the `mcpServer` option, which is absent for non-MCP tools, so check for it first.

```typescript
if (options.mcpServer) {
  console.log(options.mcpServer.name, options.mcpServer.source);
}
```